When an evaluation of an MCP (Model Context Protocol) server shows failures, Claude can investigate them through the results and traces. It can also handle the steps that come earlier: browsing saved servers, inspecting what tools they have, creating and managing evaluation suites, and launching the runs, which draw on the organization's MCPJam credits or configured provider keys. These abilities come from the MCPJam connector in the Claude marketplace, for users with an MCPJam account and access to a project.